Who decides whether a paused tool call goes ahead in Claude Managed Agents (beta)? The developer's code does, either by consulting a person or by checking the call against its own rule. A function that returns true for everything is never acceptable, and a run that nobody is watching should get a denial. In C# this logic is a function you author, here named `Approve`, whose arguments are the tool's name and an `IReadOnlyDictionary<string, JsonElement>` of input.

```csharp
// someoneIsWatching and AskPerson are your own code.
bool Approve(string name, IReadOnlyDictionary<string, JsonElement> input) =>
    someoneIsWatching && AskPerson(name, input);
```